To log when summarization begins and when it is done, a Python program streaming from the Claude Messages API watches two signals. The start is a `content_block_start` event with block type `"compaction"` instead of `"text"`. The finish is a delta typed `"compaction_delta"`, which brings the full summary. Both belong to threshold compaction, a beta feature used through `client.beta.messages.stream`.

```python
with client.beta.messages.stream(
    betas=["compact-2026-01-12"],
    model="claude-opus-5-6",
    max_tokens=16000,
    messages=messages,
    context_management={"edits": [{"type": "compact_20260112"}]},
) as stream:
    for event in stream:
        match event.type:
            case "content_block_start":
                if event.content_block.type == "compaction":
                    print("Compaction started...")
            case "content_block_delta":
                if event.delta.type == "compaction_delta":
                    print("Compaction complete")
```